Developers who want to add SumUp payment processing to an app can get guided implementation from Claude through a marketplace plugin. The guidance spans terminal flows for in-person card payments as well as online checkout flows. The plugin that supplies these payment integration skills is named SumUp, and it appears in the Claude plugin marketplace on claude.com.